Environments can be both archived and deleted through the beta side of the Anthropic Rust SDK. Archiving sends `POST /v1/environments/{environment_id}/archive` via `archive(EnvironmentArchiveParams)` and yields `BetaEnvironment`, while deleting sends `DELETE /v1/environments/{environment_id}` via `delete(EnvironmentDeleteParams)` and yields `BetaEnvironmentDeleteResponse`. A `BetaEnvironment` also comes back from `create(EnvironmentCreateParams)` on `POST /v1/environments`, from `retrieve(EnvironmentRetrieveParams)` on `GET /v1/environments/{environment_id}`, and from `update(EnvironmentUpdateParams)` on `POST /v1/environments/{environment_id}`. Listing with `list(EnvironmentListParams)` on `GET /v1/environments` gives `Page<BetaEnvironment>`. The resource holding all six is `client.beta().environments()`.

```rust
// params is an EnvironmentDeleteParams
client.beta().environments().delete(params).await
```